`highlight_text` is the text markup type that the PDF Viewer plugin's `/pdf-viewer:annotate` command recommends for annotating text in a PDF. The command's tips tell Claude to prefer it over manually specified `rects`. The stated reason is that `highlight_text` finds the coordinates automatically. The plugin is published by Anthropic in the GitHub repository anthropics/knowledge-work-plugins.